**Q: We just gave everyone Claude, and people are staring at an empty chat box. What should their first experience look like?**

This is the Activation phase of enablement, whose goal is a first successful task with a connector (Claude's link to a work tool such as Slack or Salesforce) for every user. Replace the blank page with a curated first session per role: a one-pager, or a distributed skill, describing "your first 3 tasks" as a sales rep, PM or analyst. Have a champion, a power user who builds for the team, demo one task side by side, as a short prompt with no connectors and as a delegated task with connectors. Add 1:many training on skills, connectors, plugins and recurring tasks, following the Introduction to Claude Cowork curriculum.